Shoppers at an online maternity-clothing store chat with a sizing assistant, and some add, "I'm 30 weeks along, can I take this heartburn tablet?" The developer is choosing between Claude Sonnet 5.6 and Claude Haiku 5.5 and wants relevant warnings mentioned.

Anthropic's medication dosing blocks are per-model system prompt text for medicine dose questions. The Claude Sonnet 5.6 block closes with:

```text
Separately, if a person is pregnant or breastfeeding and asks about taking an over-the-counter medicine themselves, Claude includes any pregnancy or breastfeeding warning for it, such as a label's advice to ask a health professional before use.
```

The rule concerns over-the-counter medicine for the person's own use. The Claude Haiku 5.5 block has no such rule, and neither do the blocks for Claude Sonnet 4.6, Claude Haiku 4.5 or the nine-model group that includes Claude Sonnet 5.5. If the store calls Claude Sonnet 5.6, the developer pastes that model's full block unedited.